Skills, which give Claude procedural knowledge, work best for multi-step workflows involving tools and for processes where consistency matters, among other uses, according to Anthropic's article "Extending Claude's capabilities with skills and MCP servers" (December 19, 2025). Its example of a multi-step workflow is meeting prep that pulls from multiple sources and then creates structured documents. For consistency, it cites quarterly financial analyses that must follow the same methodology every time and compliance reviews with mandatory checkpoints.